**I've seen `skill://` URIs in a few different projects and they didn't seem to work alike. Was that ever addressed?**

Yes, that inconsistency was one of the reasons for the Model Context Protocol (MCP) Skills Extension, SEP-2640 (created 2026-04-23). With no shared convention, several independent implementations had each invented their own `skill://` URI structure, and their semantics diverged on authority, path, and sub-resource addressing. The extension supplies a common convention in which each file of an Agent Skill directory is an MCP resource, and servers SHOULD use this form:

```
skill://<skill-path>/<file-path>
```

Here `<skill-path>` locates the skill directory and `<file-path>` is relative to its root. SEP-2640 is a Final historical record, and the current MCP specification is authoritative.